The pitch-deck skill, part of the Pitch Agent plugin in Anthropic's financial-services GitHub repository, gives Claude instructions for filling investment banking PowerPoint templates with data. Among its critical anti-patterns it names text-based "tables": table-like content assembled from pipe characters (`|`), tabs or spaces instead of an actual PowerPoint table object. According to the skill, such content is not a table at all. It gives three reasons: the columns will never align properly, the content cannot be formatted consistently, and the result looks unprofessional.